Between a conversational request about ClickHouse data and the results that come back, an agent works out what the user intends, makes a plan of steps, and calls the tools which that user has configured. It then hands the results to the user. This is how the agent in ClickHouse Agents operates. Claude powers that feature, which is part of ClickHouse Cloud, a fully managed analytical database.